After every training webinar, Hannah, who runs continuing education for a trade association, needs to know who came, who did not, what people asked and how they voted. She is scripting this report and assumes that looking back at finished sessions needs a special permission.

The ordinary webinar read scopes are enough. The Zoom plugin's classic OAuth scopes reference, part of Anthropic's knowledge-work-plugins repository, places five attendance and past-webinar APIs under both `webinar:read` and `webinar:read:admin`. A scope is the named permission that a Zoom app holds.

List webinar participants and Get webinar absentees address attendance. List Q&As of a past webinar and List past webinar poll results address the questions and votes, and List past webinar instances lists earlier occurrences. Hannah picks `webinar:read` ("View your webinars") for her own sessions, or `webinar:read:admin` ("View all user Webinars") for other users' sessions as well.